A school quiz generator lets teachers pick which Claude model writes their questions, so its C# developer needs the complete model list. Her first attempt put `await foreach` straight on `client.Models.List()`, and it did not compile.

In the Anthropic C# SDK, `client.Models.List()` returns a `Task<ModelListPage>`: a task that yields one page of results. That task is not async-enumerable, so she has to await it before iterating. The page then offers two routes. `Items` holds only the models on that single page, while `Paginate()` moves through every page. A complete picker needs `Paginate()`.

```csharp
using System;
using Anthropic;

AnthropicClient client = new();
var page = await client.Models.List();

// This page only
foreach (var m in page.Items) { Console.WriteLine(m); }

// Every page
await foreach (var m in page.Paginate()) { Console.WriteLine(m); }
```